When an AI video is generated in separate segments, the location needs to stay the same from one cut to the next. QuickDesign's skill covers this with a fixed phrase added to the prompt, followed by specific tokens describing the scene:

```
"in the same exact setting throughout — <specific scene tokens>"
```

The skill's narrative-arc reference calls this line the setting pin, and it sits alongside the reference image, which carries identity, wardrobe and the look of the location.